Reviewers at a trivia-game company want the records they examine to land in the Amazon S3 bucket that their workspace already uses. Under Enterprise Frontier Safeguards (EFS, in beta), that bucket is customer-owned storage for Sealed Safety Data, named in `inference_data_privacy.safeguards_storage`.

A second Admin API field, `inference_data_privacy.transcripts_storage`, sends Transcripts and Safety Cases to the bucket. The Claude Console calls it **Safety Case and Transcript storage**. Set it to type `external` with the same ID as `safeguards_storage`. One `POST /v1/organizations/workspaces/{workspace_id}` request can set both fields, and if a check fails on either one, Anthropic stops the whole request.

Only some buckets qualify. On Claude Platform, a bucket whose role names start with `anthropic-efs-<RoleDigest>-` can receive Transcripts and Safety Cases. A bucket with fixed role names, such as `anthropic-efs-ingest`, can't.